**`tar`, `keep-names.sh` and `cp` in one chain**

`tar`, `keep-names.sh` and `cp` make up the command that prepares a Docker Compose upgrade of self-hosted Claude Managed Agents. Run it from the old stack's Compose directory, with that stack still running:

```bash
releases="<directory>"
tar -xzf "$releases/<archive>.tar.gz" -C "$releases" &&
sh "$releases/<archive>/compose/keep-names.sh" && cp .env compose.config.yaml "$releases/<archive>/compose/"
```

`<directory>` stands for the full path of the permanent directory holding the new archive, and `<archive>` for the archive's file name minus `.tar.gz`. Should any command fail, resolve the error first and only then edit the new files.